**Q: I want a first draft of a blog post from Anthropic's Marketing plugin. What do I tell it, and what comes back?**

Use `/draft-content`, the command that drafts blog posts, social media, email newsletters, landing pages, press releases and case studies. The plugin's README gives this example, which supplies six inputs:

```
> /draft-content
Type: blog post
Topic: How AI is transforming B2B marketing
Audience: Marketing directors at mid-market SaaS companies
Key messages: AI saves time on repetitive tasks, improves personalization, requires human oversight
Tone: Authoritative but approachable
Length: 1200 words
```

According to the README, the result is a structured blog post draft with an engaging headline, an introduction with a hook, organized sections, SEO-optimized subheadings and a clear call to action.